**Q: Same test cases, same harness, so a cost and speed comparison between two Claude API variants has to be fair, doesn't it?**

Not automatically, because two rig effects can tilt it. The first is prompt caching. If one variant runs on a warm cache and the other runs cold, the differences in cost and latency are partly an artifact of run order. Compare the cache-read share of each variant and flag the comparison when the shares differ materially. The second is retries. If client-side retries count as latency, whichever variant hit more transient errors looks slower. Time only the final successful request so that those errors stay out of the model-latency figure.